The `read:compliance_org_data` scope lets keys read plugins, connectors, and connector requests through Anthropic's Admin API, but only while the Compliance API is on. With the Compliance API off, keys can't use this scope to read those resources. After the organization turns the Compliance API back on, keys can read plugins, connectors, and connector requests again.